`"max_tokens"` and `"model_context_window_exceeded"` are the two `stop_reason` values in the Claude Messages API that report a size limit. `"max_tokens"` means the response reached the `max_tokens` limit set in the request or the model's maximum. `"model_context_window_exceeded"` means the model reached its context window limit. The `max_tokens` request parameter is the maximum number of tokens to generate before stopping, and different models have different maximum values for it.